`TranscriptsRolePolicy` and `ReviewRolePolicy` are standalone `AWS::IAM::RolePolicy` resources in the CloudFormation template for a customer-held Amazon S3 bucket under Claude Platform's Enterprise Frontier Safeguards (EFS). They hold the S3 and KMS permissions of the transcripts role and the review role. The first is named `anthropic-efs-transcripts-${BucketName}` and the second `anthropic-efs-review-${BucketName}`, with the template filling in the bucket name. The review-only copy of the template declares the first one like this:

```yaml
TranscriptsRolePolicy:
  Type: AWS::IAM::RolePolicy
  Properties:
    RoleName:
      Ref: TranscriptsRole
    PolicyName:
      Fn::Sub: "anthropic-efs-transcripts-${BucketName}"
```